The Meeting Request Extractor, a TypeScript listener in the Claude Agent SDK email agent demo, takes three actions once Claude confirms that an email is a meeting request: it sends a high-priority notification, adds the "meetings" label and stars the email. Its `description` says that it creates calendar events, but the example handler contains no such step. In the code, `meetingInfo` is the formatted meeting text.

```typescript
await context.notify(meetingInfo, {
  priority: "high"
});

await context.addLabel(email.messageId, "meetings");
await context.starEmail(email.messageId);
```